**`/status` on Google Cloud's Agent Platform**

The `/status` command in Claude Code shows which Google Cloud project a session is using on the Google managed service. Its API provider line reads Google Vertex AI, the label for Agent Platform. The GCP project line gives your project ID, the Default region line gives your region, and the Model line gives the resolved model. Compare the project ID with the project where the Agent Platform API was turned on and the Claude models were enabled.